The Workbench is a part of the Anthropic Console that serves as an interactive environment for testing API calls. Anthropic presents it as the Console's tool for writing prompts. Inside the Workbench, a developer can give a prompt an effective structure, incorporate examples into it, and integrate external tools while trying out the resulting calls interactively.